Two separate organizations might send Claude exactly the same system prompt and the same document, each marked with `cache_control`. The second one gets no cache read from the entry that the first one wrote, because identical wording is not enough to cross that boundary. Claude's prompt caching, the feature that reuses stored prompt prefixes, keeps every organization's caches apart from all others. This rule is called organization isolation.